How can you tell when context editing has triggered? Context editing is Claude's automatic context management, and one of its strategies clears old tool results once the context grows large. The Claude Cookbook's Python memory notebook makes these moments visible by printing clearing statistics, such as how many tokens were saved and how many tool uses were cleared. The helper in `demo_helpers.py` that produces this display is `print_context_management_info()`.

```python
from memory_demo.demo_helpers import print_context_management_info
```